The board of a youth sports nonprofit wants its field renovation funded in 18 months. Callum, who leads development, already has a gift pyramid from the Claude app listing the gifts and prospects per tier, but it says nothing about how long those gifts take to land.

A gift pyramid is a snapshot, while feasibility is really about time. Claude can turn the pyramid into a cultivation timeline, stretching each tier across the months it typically takes to cultivate a donor and close the gift. Callum continues the same conversation: "For each tier, give me a rough cultivation timeline, meaning how long from first real conversation to close, and lay it out so I can see whether an 18-month campaign is realistic given where our pipeline actually is today."